Consider a nightly job on self-hosted Claude Managed Agents that was due three hours before the servers came back from a total outage. It won't run on recovery, since a missed scheduled run starts only when it is both the most recent one and under an hour late. Earlier missed runs are skipped in any case. Evidence of what was lost sits in the server's log, where the phrase to look for is `skipped a deployment's scheduled runs`.